**Questions administrators ask about Claude's Microsoft 365 connector**

**Who runs it, and what does it reach?**
Anthropic hosts the connector. Through permissions delegated by each user, Claude can access Outlook, SharePoint, OneDrive and Teams.

**Is it limited to business plans?**
No. Free, Pro, Max, Ultra, Team and Enterprise all have it.

**How is the publisher's identity confirmed?**
Anthropic completed Microsoft's publisher verification process. Its verified Microsoft Partner Network account is associated with the connector's applications.

**Does work or school content leave the tenant?**
The originals stay where they are. Acting as a secure proxy, the connector retrieves data only on demand during active queries and keeps no cache of file content. Copies are possible in one case: Claude can ask for the original of some files and email attachments and save it outside Microsoft 365, in the cloud environment or on the computer running Claude. This is in gradual rollout and is not available to all organizations.

**How is access turned off?**
Disabling the connector in Claude organization settings ends all of it. To remove only a particular capability, revoke its permissions in the Microsoft Entra Admin Center. Individuals have a control of their own, since they can toggle off selected connector tools while chatting.

**Can people be kept from approving other apps by themselves?**
Yes. A Microsoft Entra Global Administrator can choose "Do not allow user consent," found under Entra ID > Enterprise apps > Consent and permissions > User consent settings. With that setting, people can't approve other apps' access to the organization's Microsoft 365 data on their own.